A script that keeps sending a classic claude.ai project's ID to the beta project tag endpoints after the project was upgraded will tag only the archived classic project. Those tags don't reach the project in the new projects experience, which is where new work now runs. Tagging that new work requires switching the script to the upgraded project's ID.